Phase 6 of the `build-mcp-server` skill, titled "Test in Claude and publish", is the last phase of that skill's workflow. The skill belongs to the `mcp-server-dev` plugin in Anthropic's `claude-plugins-official` GitHub repository and guides a developer through building a Model Context Protocol (MCP) server. Phase 6 begins once the server runs and has four steps, in this order: test against real Claude, run the pre-submission checklist, submit to the Anthropic Directory, and recommend shipping a plugin that wraps the MCP server with skills.